A school-lunch ordering service has a setup form with two boxes for each Claude model, "short name" and "long name", and the developer has marked both as required. Saving works for Claude Haiku 4.5, but the long box stays empty for every other model.

The form assumes a pattern that holds only once. Claude Haiku 4.5 has two exact model IDs: the alias `claude-haiku-4-5` and the full ID `claude-haiku-4-5-20251001`. The alias is the one to use. Every other current Claude model, for example Claude Sonnet 5.6 (`claude-sonnet-5-6`) or Claude Haiku 5.5 (`claude-haiku-5-5`), has its alias alone, with no separate full ID. The fix is a single box that stores the alias. Filling the second box with a made-up date suffix would produce a constructed ID, and incorrect IDs cause errors from the Claude API.